**Skills-directory plugin (Claude Code)**

A skills-directory plugin is a folder inside `~/.claude/skills/`, your personal skills directory, that contains the manifest file `.claude-plugin/plugin.json`. The manifest is the JSON file that names a plugin. Claude Code picks up every such folder at the start of a session, so you pass no flag and run no install command. The exception is an administrator who has blocked skills-directory plugins, in which case they don't load. A folder named `my-tool` qualifies when this file exists:

```
~/.claude/skills/my-tool/.claude-plugin/plugin.json
```